**My plan for silencing Claude in #design-critique is to delete the channel from Claude Tag entirely. No config means no Claude, right?**

Not necessarily. A removed channel has no settings of its own, so it inherits whether Claude is on, such as from its Slack workspace. Removal leaves that inherited value unchanged. If the value is off, Claude stays off in the channel. If it is on, Claude answers the next time someone mentions it.

You would also permanently lose the channel's sessions and memory in Claude Tag. To keep Claude out of #design-critique, keep the channel and change its settings to turn Claude off. With the Claude Tag API, a beta for Claude Enterprise organizations only, that means setting the channel's `enabled` to `false`.